`bedrock-runtime` and `bedrock-mantle` are two Amazon Bedrock endpoints, and each keeps its own data retention mode setting. For a company setting up zero data retention (ZDR) for its end customers, this means the mode `none` is applied endpoint by endpoint. The value `none` tells Amazon Bedrock to block any model that would store requests or responses. Set it in each AWS region that you use, and only in accounts that have ZDR.